# Triage rules for automated dependency pull requests: Anthropic SDKs and API version 2026-10-21

A dependency bot that opens one pull request per package splits upgrades that Anthropic's SDKs expect to arrive together. In TypeScript, C# and Java, a core SDK has companion packages for platforms such as Bedrock, Vertex, Foundry, AWS and Google Cloud. When a project adopts Claude API version `2026-10-21`, merge core and companions as one change.

**TypeScript group.** `@anthropic-ai/sdk` 1.0.0 goes with v1 of `@anthropic-ai/bedrock-sdk`, `@anthropic-ai/vertex-sdk`, `@anthropic-ai/foundry-sdk`, `@anthropic-ai/aws-sdk` and `@anthropic-ai/google-cloud-sdk`. The requirement runs both ways: v1 companions need a v1 core, and older companions need a core below 1. Merging only the core pull request leads the package manager to install a second, older `@anthropic-ai/sdk` for the companion that stayed behind.

**C# group.** `Anthropic` 13.0.0 goes with 1.0.0 of `Anthropic.Bedrock`, `Anthropic.Vertex`, `Anthropic.Foundry`, `Anthropic.Aws`, `Anthropic.GoogleCloud` and `Anthropic.Mcp`, each of which needs the 13.0.0 core. Do not approve a core-only pull request on the strength of a successful install. Earlier companion versions install beside 13.0.0 and can then fail at run time.

**Java group.** One number covers everything. `com.anthropic:anthropic-java` 3.0.0 goes with 3.0.0 of `anthropic-java-bedrock`, `anthropic-java-vertex`, `anthropic-java-aws`, `anthropic-java-foundry`, `anthropic-java-google-cloud` and `anthropic-java-mcp`.

| Language | Core target | Companion target |
|---|---|---|
| TypeScript | 1.0.0 | v1 |
| C# | 13.0.0 | 1.0.0 |
| Java | 3.0.0 | 3.0.0 |

**Hold rule.** Leave the whole group unmerged in a project that calls a model numbered 4.6 or lower on Amazon Bedrock. Such calls stay on the SDK version in use until they are switched to a Claude 4.7 or later model.